**Q: Can I use the instruction sources list to split a Claude Tag channel's combined instructions back into workspace and channel parts?**

That list won't give you the boundaries. In the Claude Tag API (beta, Claude Enterprise only), the `instructions` entry in `sources` tells you the order of the contributing levels, so you know whose text comes first. It doesn't mark where one level's text stops. To obtain a single level's text, read that level's stored values: a `GET` on the workspace or the channel with `include_inherited` at its default of `false`. For text from your organization's Slack defaults, look in claude.ai.